**Tool Execution Error format for validation failures (SEP-1303)**

A Tool Execution Error is a Model Context Protocol (MCP) error reported inside a tool result with `isError: true`. In the "after" pattern of SEP-1303 (created 2025-08-05, status Final), an MCP server uses it to report an input validation failure on `tools/call`. The JSON-RPC response carries a `result` instead of an `error`:

```typescript
response: {
  ...
  "result": {
    "content": [
      {
        "type": "text",
        "text": "Dates must be in the future. Current date is 08/08/2025"
      }
    ],
    "isError": true
  }
}
```

The explanation goes in a `text` item of `content`. SEP-1303 is a historical record; the current MCP specification is authoritative.